**Aren't push-based and pull-based Claude ticket routing basically the same thing under two names? Tickets get classified and routed either way.**

Tickets do get routed in both, but a different side starts the work. Under the push-based approach, the support ticket system makes the first move: it triggers your code by sending a webhook event to your routing service. Under the pull-based approach, your own code moves first, running on a given schedule, pulling the latest tickets and routing them at pull time. The practical consequences differ too. Push is more web-scalable and needs a public endpoint, while pull is easier to implement and can be wasteful or slow when its frequency is set too high or too low.